A student in a newly opened clinic finishes an interview write-up and finds a closing line saying the questions were not tailored to her clinic. She wants to know why it is there and who can change it. The line comes from the `/legal-clinic:client-intake` skill in Anthropic's legal-clinic plugin (repository anthropics/claude-for-legal). When no supervisor's practice-area guide exists, the skill tells Claude to use the generic intake and to add this note at the end of the intake summary:

"This was a generic intake — your supervisor can tailor the questions for your clinic type with `/legal-clinic:build-guide`."

The note points to her supervisor, who can tailor the questions with that command. Once a guide exists for the practice area, the skill uses its questions, red flags and good-fit criteria instead of the generic defaults.